A studio testing a browser game needs an agent to keep a movement key pressed for two seconds, then sit idle while the next level loads. Rapid repeated taps don't move the character the way a sustained press does.

Two members of the browser use tool on Claude Platform (`browser_toolset_20260801`) deal with time. `hold_key` takes `text`, naming a key or chord, and `duration`, and keeps that key down for the given number of seconds. `wait` takes `duration` and simply pauses. For both, `duration` is in seconds and runs from 0 to 30, and an optional `tab_id` defaults to the active tab.

A five-second `wait` input is:

```json
{ "duration": 5 }
```

The studio's executor, the code that drives its own browser, performs the hold and the pause. Claude is told about the 0 to 30 range, but the API doesn't enforce it, so the executor should validate the value.